While upgrading a school-bus route notifier to the `anthropic` Python SDK 1.x, a developer finds this line and reaches for the keyboard, having heard that a region is now required for Claude on Amazon Bedrock:

```python
client = AnthropicBedrock()
```

The requirement is that a region be configured somewhere. It does not have to be the `aws_region=` argument. `AnthropicBedrock()` and `AsyncAnthropicBedrock()` also read `AWS_REGION` / `AWS_DEFAULT_REGION`, and after that the region of the boto3 session / `aws_profile`.

The task for each such call is to check whether the deployment provides a region. Look in env files, Dockerfiles, deployment manifests and AWS profile config in the repository. Here the Dockerfile sets `AWS_REGION`, so the line stays unchanged. Had the search been inconclusive, the call site would be reported as needing `aws_region=` or `AWS_REGION`, with no region guessed, since an unconfigured client raises `ValueError` at construction.